**Q: Enterprise admin here. Can I give different teams different maximum effort levels in Claude Code, and will that reach everyone's sessions?**

Yes to the first part. On a Claude Enterprise plan, organization admins can assign each custom role a maximum effort level for each model. Members need Claude Code v2.1.195 or later.

It won't reach every session, though. These per-role limits arrive together with organization model restrictions (the Enterprise control for disabling models for members) and cover the same ground: sessions on the Anthropic API and on LLM gateway deployments. To cap effort for people on providers such as Amazon Bedrock, Google Cloud's Agent Platform, or Microsoft Foundry, use the `maxEffortLevel` managed setting, which works with any plan and provider.